Priya maintains a small tool server that her company's assistants call, and she is tired of switching between her chat window and a separate testing dashboard every time she wants to check whether a change broke something. She asks whether she can run that work from inside Claude.

MCPJam, a listing in the Claude marketplace, covers this case. It connects Claude to a user's MCPJam projects so that the user can test and improve MCP servers. Its summary reads: "Test MCP servers, manage evaluation suites, and investigate test results from Claude." Priya opens the MCPJam page at claude.com/marketplace/plugins/mcpjam and chooses "Add to Claude". She needs an MCPJam account and access to a project, since the connector works on the projects she keeps there.